**Do I have to declare a charset when sending plugin files to the Claude Enterprise Plugins API, and if I do, which ones work?**

You don't have to. On an upload or a `validate_archive` request, the `Content-Type` header can name no charset at all. If it does name one, three are accepted:

- UTF-8
- ISO-8859-1
- US-ASCII

Naming any other charset gets a 400 response whose `error.details.error_code` is `unsupported_charset`. The problem is in the request header, so fix it there: drop the charset or switch to one of the three, then send the request again.